An admin screen for a coworking-space concierge should list each member's credential container with its name, the member's ID and its dates. The developer wonders whether creating one returns only an ID, which would force her to assemble the rest herself.

Claude Managed Agents (beta) calls this container a vault, the set of credentials belonging to an end user. Calling `client.beta.vaults.create` in the Python SDK returns the full vault record:

```json
{
  "type": "vault",
  "id": "vlt_01ABC...",
  "display_name": "Alice",
  "metadata": { "external_user_id": "usr_abc123" },
  "created_at": "2026-03-18T10:00:00Z",
  "updated_at": "2026-03-18T10:00:00Z",
  "archived_at": null
}
```

Seven fields come back. `type` is `"vault"`, `id` is the value used to reference the vault, and `display_name` and `metadata` carry what she sent. `created_at` and `updated_at` are timestamps, while `archived_at` is `null` on a newly created vault. Her table can fill its columns straight from this response.